# Worked Example: Reusing an Owner's Offer Letter

Suppose an owner is using the job-post-builder skill in Anthropic's Small Business plugin, and Phase 2 turned up the owner's existing offer letter. It covers compensation and position details and ends in a signature block. Phase 5, the offer letter phase, now follows the skill's merge step.

**Map.** The skill has Claude line up the letter's sections against the reference file, its own file for this phase.

**Identify.** Two components appear in the reference file but not in the letter: an at-will employment clause and a legal review disclaimer.

**Ask once, before writing.** Both gaps go into one question. The skill's sample reads:

> "Your existing offer letter has compensation and position details, but I noticed it doesn't include an at-will employment clause or a legal review disclaimer. Want me to add those, or keep it to your current format?"

**Add only on confirmation.** If the owner agrees, both components go in. If the owner declines, they stay out, because silent expansion of the format is forbidden.

Either way, the draft is to mirror the letter's section names, ordering, tone and signature block. Company descriptions, benefits blurbs, how-to-apply language and legal clauses get the same treatment wherever a user has established them. The skill's reasoning is that a settled format usually exists for a reason, and rewriting it silently reads as the skill knowing better.

Other phases have their own samples. For a job post (Phase 3), the flagged gaps are an opening hook and what success looks like in year one. For an interview guide (Phase 4), they are an interview stage map and a debrief guide.

The plugin states that it does not provide legal or HR advice, and that outputs should be reviewed before use.